Building a worldwide directory of film festivals means collecting hundreds of rows, and many cells, such as a festival director's earlier post, take several linked lookups. The developer plans to save money by letting Claude Fable 5 plan the job and hand the searching to a cheaper model.

On Claude Platform that design is an orchestrator with a worker, and a simpler lever deserves a test first: effort, the per-request setting that trades intelligence for cost. Anthropic measured both on DeepWideSearch, a benchmark of 220 questions in 15 domains, each mixing many-row collection with multi-hop retrieval. With 3 runs per configuration, Claude Fable 5 at `low` effort matched an orchestrator using a Claude Sonnet 5 worker and cost 29% less.

The developer should run Claude Fable 5 alone at `low` on sample directory jobs and compare accuracy and cost before building the two-model version.